**I added the 300k output beta header to my normal Claude Haiku 5.5 calls. Can I expect 300K tokens back now?**

Not on those calls. The synchronous Messages API caps Claude Haiku 5.5 at 128K output tokens. The 300K limit is a beta capability of the Message Batches API, and it takes two things together: submitting the request through the Message Batches API and including this beta header:

```
output-300k-2026-03-24
```

If your job needs outputs longer than 128K tokens, move it to batches and keep the header. The move also lowers the price, because Batch API requests on Claude Haiku 5.5 get a 50% discount on both input and output.